`interest_rate_curve` is the tool behind the curve context step, step 6, of the `/review-fi-portfolio` command in the LSEG Financial Analytics Plugin, published in Anthropic's anthropics/financial-services repository. The command tells Claude to call it for the portfolio's primary currency. With the curve in hand, Claude is to compute each bond's spread to the curve and to assess the curve environment.